Staff at a ski resort keep their rules for writing daily slope bulletins in a loose Markdown file. The resort's developer wants Claude to find those rules and use them when a bulletin is due.

On Claude Platform this is an Agent Skill, whose instructions live in a `SKILL.md` file. The file must have YAML frontmatter, a block of metadata fields, and two fields are required. `name` can be at most 64 characters long. `description` can be at most 1,024 characters long and can never be empty. XML tags are forbidden in both fields, so wrapping either value in something like `<summary>` breaks the rules.

```markdown
---
name: writing-slope-bulletins
description: Writes daily slope and lift bulletins for the resort. Use when a user asks for a slope report or a lift status update.
---
```

The name also follows character rules: lowercase letters, numbers and hyphens only, without the reserved words `anthropic` or `claude`.